**Can I script a company-wide default spend cap for Claude Enterprise?**

*I automate most of our admin work, and I'd like to manage the org default and the per-seat-tier and per-group defaults from code too. I can't find the call.*

The Spend Limits API has no such call. The only limit it can write is a per-user override, a cap for one specific member, created with `POST /v1/organizations/spend_limits`. Defaults at the seat-tier, group, and organization levels are configured in claude.ai Organization settings instead. Your scripts can still see the result of those defaults: the API shows each member's effective limit and where it is inherited from, through `GET /v1/organizations/spend_limits/effective`. Set the broad defaults in claude.ai, and use the API for individual exceptions.